A recruiter wants to pull an answer from company data for a planning meeting, but he has never written a line of code and the data team's queue is long.

Ramp, a financial operations company, addressed this kind of gap with Claude Code. According to Anthropic's customer story, Claude Code gave Ramp a natural language interface to company data, letting staff interact with its Snowflake data warehouse in ordinary words instead of complex queries. The story says this empowered non-technical staff in sales, risk, accounting, finance and recruiting to extract valuable insights directly from company data without specialized coding knowledge. A recruiter in Ramp's position falls within that list, alongside colleagues in sales, risk, accounting and finance.